To test a crop-advice app without calling the real Claude API, a .NET developer points `BaseUrl` at a fake local server. One test should prove that a 500 reply gets sent again, and another should control the pause between tries. Which details must the fake replies contain?

Two response headers steer retries in the Anthropic C# SDK. The first is `x-should-retry`, valued `true` or `false`. When it's present, the SDK obeys it instead of the HTTP status. A 500 is normally retried as a 5xx server error, but a 500 carrying `x-should-retry: false` is not, so the retry test should omit that header or set it to `true`.

The second is `retry-after`. The SDK waits as long as that header says before the next attempt. Otherwise it uses a short exponential backoff, meaning pauses that grow from one attempt to the next.